**Getting findings specific enough to act on**

To get clusters of Claude usage that a Claude Enterprise organization can act on, narrow the analysis to one functional team, for example engineering, marketing, finance, or sales, instead of covering everyone at once. Doing so focuses attention on adoption and spend, meaning task types, surfaces and connectors, and cost. This team-level scope is the more useful way to run smart reports.